**`Unable to fetch your privacy settings at this time`**

`Unable to fetch your privacy settings at this time` is a Claude Code message saying that it could not retrieve the user's privacy settings at that moment. The place to go instead is claude.ai, where the privacy settings are available at https://claude.ai/settings/data-privacy-controls.